To give Zoom breakout rooms names like Engineering, Design and Product from a web app, a developer passes an array of objects, each with a `name`, as the `data` value. Supplying a plain number instead, for instance `data: 5`, produces five rooms named automatically as Room 1, Room 2 and onward. Both forms go to the same Zoom Web SDK method, `ZoomMtg.BreakoutRoom.createBreakoutRoom`, which the Zoom plugin for Claude shows in its Breakout Rooms reference:

```javascript
ZoomMtg.BreakoutRoom.createBreakoutRoom({
  data: [
    { name: 'Engineering' },
    { name: 'Design' },
    { name: 'Product' }
  ],
  success: (response) => console.log('Rooms created:', response),
  error: (error) => console.error('Error:', error)
});
```